A robotics lab researcher runs the calculator tests in the Claude Agent SDK for Python after editing one of them, and the run reports that access to a tool was refused. He suspects a mistake in his edit but cannot tell which line is at fault.

For permission denied errors in the end-to-end tests, the SDK's e2e-tests README advises two checks. One is to verify that the `allowed_tools` parameter includes the necessary MCP (Model Context Protocol) tools. The other is to confirm that the tool names match the expected format, for which the README gives this example:

```
mcp__calc__add
```

The parts of that name are joined by double underscores. He confirms that every tool his test needs appears in `allowed_tools` and compares the spelling of each name with the example.